**What has to happen before the server boots in the self-hosted Claude Managed Agents Docker Compose stack? I'd like to understand the startup dependency.**

The database tables have to be created first. That job belongs to `migrate`, a container that runs one time and then stops. The server starts only once `migrate` has exited with status `0`, so a run that hasn't ended, or one that ended with any other status, leaves you without a server. This makes the `migrate` log the first thing to read whenever the server never comes up:

```bash
docker compose logs migrate
```

A stopped `migrate` container with status `0` is the normal result and needs no fixing.